**Effort level precedence in Claude Code**

The effort level of a Claude Code session, which controls how much the model reasons, comes from the first of these sources that applies:

1. The `CLAUDE_CODE_EFFORT_LEVEL` environment variable
2. A level picked in the session, such as with `/effort`, the `/model` picker or `applyFlagSettings()`
3. The `--effort` flag at launch
4. Your settings: the level saved for the model, or an `effortLevel` key
5. The model's default effort